**Q: I put `"strict": true` inside my `input_schema`, since that's the thing being enforced. Is that the correct spot for a Claude API tool?**

It belongs one level up. Strict tool use, which makes Claude's tool inputs follow your JSON Schema, is enabled by a top-level property of the tool definition. Place `"strict": true` as a sibling of `name`, `description` and `input_schema`, as in this JSON definition:

```json
{
  "name": "get_weather",
  "description": "Get the current weather in a given location",
  "strict": true,
  "input_schema": {
    "type": "object",
    "properties": {
      "location": {"type": "string"}
    },
    "required": ["location"],
    "additionalProperties": false
  }
}
```

When you write the same definition as a dictionary for the Python SDK, the booleans become `True` and `False`, so the line reads `"strict": True`.